Hannah builds a physics homework helper and asks Claude to reason before answering. The reasoning and the result arrive as one run of text, and she has been cutting out the last sentence in the hope that it is the answer.

XML tags give the prompt the structure it lacks. According to the evaluation answers in the Claude Cookbook guide "Retrieval augmented generation" (July 2, 2024), tags such as `<thinking>` and `<answer>` can be combined with chain of thought reasoning, where Claude works through a problem, to create structured, high-performance prompts. Her prompt might read:

```
Work through the problem in <thinking> tags, then give the result in <answer> tags.
```

Chain of thought suits tasks that need in-depth thinking, and its longer output may impact latency.